**Renamed my MCP server entry: what else must change?**

*I'm changing the name of a server in my Claude agent's MCP config from "gh" to "github". Does anything else refer to that name?*

Yes, the toolset entry does. Claude Managed Agents (beta) links an `mcp_toolset` entry to its server by name: the entry's `mcp_server_name` must equal the `name` of a server in the `mcp_servers` array. Both values need to read `github`.

The spelling of the fields depends on the SDK:

| SDK | Toolset field | Server array | Server's name field |
| --- | --- | --- | --- |
| Python | `mcp_server_name` | `mcp_servers` | `name` |
| Java, PHP | `mcpServerName` | `mcpServers` | `name` |
| C# | `McpServerName` | `McpServers` | `Name` |
| Go | `MCPServerName` | `MCPServers` | `Name` |

C# and Go capitalize the MCP prefix differently.